**"Delete API key" in the Claude Console**

"Delete API key" is the Claude Console option that revokes a Claude API key, and Anthropic recommends using it immediately when a key is suspected of being compromised. To reach it, log in to the Claude Console account, open the API keys page (platform.claude.com/settings/keys), and click the menu shown as three horizontal dots next to the key in question. The option appears in that menu.